**Q: What does the worker-classification skill in claude-for-legal actually do?**

It classifies a working arrangement that a company is planning. The skill belongs to the employment-legal plugin in Anthropic's claude-for-legal GitHub repository. It takes a proposed engagement and sorts it into one of four categories: employee, independent contractor (IC), temp or vendor. To do that, it runs the classification tests that apply in the relevant jurisdiction. It also flags misclassification gaps, meaning places where the arrangement the company intends does not match what the facts support. The skill is for prospective use only, so it covers engagements that have not started. For a relationship that already exists, it directs the user to consult counsel.